**The `converse` method on the boto3 Bedrock Runtime client**

`converse` is the method of the boto3 Bedrock Runtime client that sends a request to Claude on Amazon Bedrock from Python. It takes `modelId`, which identifies what to run, and `messages`, a list holding your user message. The example below uses the inference profile ID for Claude Haiku 4.5:

```python
import boto3

client = boto3.client("bedrock-runtime", region_name="us-west-2")
model_id = "us.anthropic.claude-haiku-4-5-20251001-v1:0"
user_message = {"role": "user", "content": [{"text": "What's 1+1?"}]}

response = client.converse(
    modelId=model_id,
    messages=[user_message]
)
```